**Scopes, paths and patterns: where to look when building on Zoom Events**

Someone implementing a Zoom Events call has three places to consult. Exact scopes come from the operation's page on the Zoom API Hub and should be confirmed before implementing, because scopes are set operation by operation and are often granular. Orchestration patterns come from the `../examples/` folder, which is not authoritative for path names. Discovering which endpoints exist is the job of `events.md`, the Events API reference in the partner-built Zoom plugin of Anthropic's `knowledge-work-plugins` repository, which gives this guidance.